# Worked example: a first delivery and a revision as Word documents

Suppose a teacher asks Claude to differentiate a lesson, and Claude follows the Word path of the `k12-lesson-differentiation` skill from Anthropic's `anthropics/k12-teacher-skills` repository. The documents are rendered from `differentiation.json`.

**First turn.** Once `differentiation.json` is ready, Claude renders the teacher plan and the three group worksheets in that same turn with one command:

```bash
bash scripts/render_all.sh differentiation.json "$OUTPUT_DIR"
```

The output goes directly into `$OUTPUT_DIR`. Claude deletes and moves nothing that the script wrote, including the `.html` and `differentiation.json` working files that the teacher never sees, because a later revision will re-render from them.

Claude then presents the four Word documents as one set. It attaches the three worksheets first and `teacher_plan.docx` last. Chat surfaces put the newest attachment at the top, so this order places the teacher plan above the worksheets.

**Second turn.** The teacher asks for a change to the Group B worksheet. Claude does not edit `worksheet_group_b.docx`, because the skill forbids editing a generated document directly. It makes the change in `differentiation.json` and reruns the identical command:

```bash
bash scripts/render_all.sh differentiation.json "$OUTPUT_DIR"
```

All four documents re-render instantly, the teacher plan and the other two worksheets included.